**Per-workspace and per-channel Claude Tag controls on the Team plan**

The per-workspace and per-channel controls in Claude Tag are an enable switch and a **Claude Tag version** setting on each Slack workspace's and channel's page. A Team plan organization gets them when at least one of these holds:

* The **Slack** page, a workspace, or a channel is set to **Legacy (disabled)**.
* A workspace or channel is set to **New** on its own page.
* A channel is switched off on its own page.
* A bundle or connector is added directly to a channel.